**Lecture notes: from an estimate to the `usage` report when Claude thinks**

Cost estimates for thinking, Claude's reasoning before an answer, begin with a tidy three-part model. Take Claude Opus 5.5, priced in USD at $4 per million input tokens and $20 per million output tokens. A 2,000-token prompt costs $0.008 as input. Thinking for 3,000 tokens costs $0.06 and a 500-token answer costs $0.01, both as output. Reasoning dominates.

A Claude API response reports those parts in a nested form. Here is a smaller call:

```json
{
  "usage": {
    "input_tokens": 64,
    "output_tokens": 505,
    "output_tokens_details": {
      "thinking_tokens": 163
    }
  }
}
```

Thinking and answer are merged in `output_tokens`, the billed figure of 505, while `thinking_tokens` says that 163 of them were reasoning. In a stream, the `output_tokens_details` object shows up once, in the final `message_delta` event.

Real traffic departs from the three-part model in several ways:

- **An added prompt.** With thinking active, the API inserts a system prompt that supports it, beyond whatever the developer sent.
- **Progress updates.** These raise `output_tokens` by their full length, yet `thinking_tokens` ignores them. A high output count with a modest thinking count can have this cause.
- **Work by other model calls.** A compaction summary, a call to the advisor tool, or an attempt that preceded a server-side fallback is omitted from both counts. Such usage is listed in `usage.iterations`, one entry at a time.

The last point limits what can be measured. Entries in `usage.iterations` carry no thinking count, so a "share of tokens spent thinking" metric can be computed for the response itself but not for those extra calls.